Roughly 2.04M subagent tokens, 35 agents and 21 minutes went into Step 3 of a C → Rust test migration that produced 7 files and 2,513 lines of Rust. The fixers in Step 4 needed far less: around 0.51M tokens, 12 agents and 3.5 minutes. Session receipts are the basis for these approximate figures, which describe Run 3 of the Claude Code Migration Kit, carried out on 2026-06-11 and reported in the RUN-NOTES.md of Anthropic's repository.